A homeowners' association management tool produces PDF meeting packets and budget workbooks with a tangle of home-made templating code. The developer would like Claude to build those documents, plus follow the company's own formatting routine, while calling Claude through AWS.

Agent Skills fit this, and Claude Platform on AWS supports both kinds: pre-built Skills and custom ones. All the pre-built Skills (PowerPoint, Excel, Word and PDF) work without extra setup, so the PDF Skill suits the packets and the Excel Skill suits the workbooks. The company's formatting routine is a candidate for a custom Skill.

A request specifies Skills with the `container.skills` parameter, the same parameter used on the first-party Claude API. There is no AWS-specific way to learn, and a request body that already sets `container.skills` for the Claude API keeps that parameter on Claude Platform on AWS.